**Cowork seems to have two ways of getting on the web. Which should I pick?**

Choose by where the work is. Claude Cowork's built-in browser is Claude's own browser in the side panel of the Claude Desktop app. There is nothing to install, and it leaves your tabs and logins untouched. Pick it when you want to hand off the web part of a task and carry on with your own work.

Claude in Chrome is an extension through which Claude works in your own Chrome browser, on the page you already have open and with the accounts you're already signed in to. Pick it when the work is on a page in front of you.